Hiro is adding a status badge to his meeting client that shows whether the call is end-to-end encrypted. He guessed the getter's name from the interface name, and his guess doesn't match what the SDK offers.

In the Zoom Meeting SDK, the cross-platform `IMeetingEncryptionController` reports E2E (end-to-end) encryption status, and it is obtained with `GetInMeetingEncryptionController()`. The getter carries "InMeeting" in its name, unlike the interface.

```cpp
IMeetingEncryptionController* encryptionCtrl = meetingService->GetInMeetingEncryptionController();
```

The Zoom plugin's singleton hierarchy guide lists three more cross-platform utilities that Hiro may meet while finishing the client. `IMeetingReminderController`, from `GetMeetingReminderController()`, deals with meeting reminders and notifications. `IMeetingConfiguration`, from `GetMeetingConfiguration()`, handles meeting behavior configuration. `IListFactory`, from `GetListFactory()`, is a factory for creating SDK list objects.